An indie game studio is starting a Rust tool that turns designers' monster descriptions into stat blocks. The programmer has an empty Cargo project and wants Claude's answers to arrive as her own structs. Her first question is which crates to install.

Typed structured outputs in Anthropic's Rust SDK, where a Rust type defines the JSON that Claude returns, use three crates and two feature flags. One command adds them all:

```bash
cargo add anthropic schemars serde --features anthropic/schemars,serde/derive
```

The `anthropic` crate is the SDK, and the command turns on its `schemars` feature. The `schemars` crate supplies `JsonSchema`. The `serde` crate supplies `Deserialize`, and the command enables its `derive` feature. Her type then derives both:

```rust
use schemars::JsonSchema;
use serde::Deserialize;

#[derive(Debug, Deserialize, JsonSchema)]
struct Monster {
    name: String,
    can_fly: bool,
}
```

Naming the type in `client.messages().parse::<Monster>(params)` sends its transformed schema as `output_config.format` and returns the deserialized value in `parsed_output`.